**How to change Claude Code settings with `/config`**

Claude Code's `/config` command gained a direct syntax in version 2.1.181 and further changes in 2.1.183. These steps assume 2.1.183 or later.

1. List the shorthand keys. Version 2.1.183 added a help flag that shows every key available for the direct syntax:

```
/config --help
```

2. Set a value from the prompt. The `/config key=value` form, added in 2.1.181, sets any setting and works in interactive sessions, print mode (`-p`) and Remote Control:

```
/config thinking=false
```

3. Use the keys as 2.1.183 redefined them when you work in the `/config` list. Enter and Space both change the selected setting. Esc now saves and closes, where it previously reverted, so pressing it no longer undoes a change.

4. Look for configuration problems yourself. Version 2.1.183 removed the "setup issues" line that appeared under the logo at startup. Run `/doctor` to see configuration issues, or use `--debug`.

Several settings from nearby releases affect what Claude Code displays or writes. Since 2.1.176, session titles are generated in the language of your conversation, and the `language` setting pins a specific language. That release also added `footerLinksRegexes`, which shows link badges matched by regular expression in the footer row and can be configured through user or managed settings. Version 2.1.183 added `attribution.sessionUrl`, a setting for omitting the claude.ai session link from commits and PRs in web and Remote Control sessions.